**I'm fairly new to programming and a friend said Claude Code has some kind of teaching mode built in. I remember the names as "Tutor" and "Verbose". Have I got that right?**

The feature exists, but those names are wrong. What your friend means is output styles, which Claude Code released in version 1.0.81. That release included two new built-in output styles that Anthropic's changelog describes as educational, and they are named "Explanatory" and "Learning". If you go looking for them, search for the term "output styles" and those two names. The changelog entry for 1.0.81 points to the documentation at https://code.claude.com/docs/en/output-styles.